Years ago, an amateur sports league platform built a login endpoint that answers with home-made fields called `token` and `ttl`. The team now wants AI agents to reach its fixtures MCP server and wonders what the reply should look like.

For Claude Managed Agents, the fit is workload authorization grants (beta, available by request). Anthropic posts a short-lived JWT identifying the agent, the server verifies it, and a successful reply is JSON with four fields:

```json
{
  "access_token": "eyJhbGciOiJSUzI1NiIs...",
  "token_type": "Bearer",
  "expires_in": 300,
  "scope": "tickets:read"
}
```

`access_token` holds the token, with its audience restricted to the request's `resource` value. `token_type` is `"Bearer"`. The `expires_in` of 300 and the `scope` of `"tickets:read"` are example values. `expires_in` is always included so that Anthropic can renew in time, and no refresh token is issued.